Statuses `408` and `429` each come with retry advice in the Glean API reference of the enterprise-search skill, found in Anthropic's claude-tag-plugins repository. A `408` means the search timed out, and the caller should retry with a narrower query or with a datasource filter, which restricts results to a named app. A `429` means the caller is rate limited and should back off and retry once.